**Q: I'm new to tracing. How do I get trace data from Anthropic's API itself instead of from the SDK in my code?**

Add an OpenTelemetry destination in the Claude Console. The Console has an OpenTelemetry page with an "Add destination" button, and a trace destination on that page can show a Healthy status. This is the route for spans, the records that make up a trace, that come from the Claude API itself, while the Claude SDK is the other place spans come from. Both belong to Anthropic's OpenTelemetry export, which is in beta, covers Messages API requests and Claude Managed Agents sessions, and sends traces to any platform that accepts OTLP, the OpenTelemetry protocol.